`tool_choice={"type": "any", "disable_parallel_tool_use": True}` in the Claude Python SDK produces exactly one tool call. The `any` type works only on models that support forced tool use, such as Claude Opus 5 (`claude-opus-5`). Sending it to a model that lacks forced tool use results in a 400 error.

```python
client = Anthropic()

response = client.messages.create(
    model="claude-opus-5",
    max_tokens=1024,
    tools=[
        {
            "name": "get_time",
            "description": "Get the current time in a given timezone",
            "input_schema": {
                "type": "object",
                "properties": {
                    "timezone": {
                        "type": "string",
                        "description": "The timezone, e.g. America/New_York",
                    }
                },
                "required": ["timezone"],
            },
        }
    ],
    tool_choice={"type": "any", "disable_parallel_tool_use": True},
    messages=[
        {
            "role": "user",
            "content": "What time is it in New York and Los Angeles?",
        }
    ],
)
print(response.content)
```